"Batch dominates" is one of the issues listed in the troubleshooting table of the MultiVI reference in the bio-research plugin's scvi-tools skill. The table gives strong technical effects as the cause and says to ensure `batch_key`, the name of the batch column, is set. In the same reference's `analyze_multiome` pipeline function, the argument defaults to `None`, so it has to be passed explicitly:

```python
mdata, model = analyze_multiome(
    adata_rna,
    adata_atac,
    batch_key="sample"
)
```